**Who is responsible for what in keep-tail compaction**

Keep-tail compaction (beta, header `compact-2026-09-04`) summarizes the older part of a conversation on the Claude API while the most recent turns continue word for word. The work is divided between the API and the application, and most of the decisions belong to the application.

**The API's share.** Given a compaction request, the API writes a summary covering every message in that request. It does not hold any of them back. It also enforces one structural rule: when the submitted messages finish with an `assistant` turn containing a tool call that has no result yet, the request is rejected.

**The application's share.** Since no request parameter names the turns to preserve, the application chooses a cut point in its own history. It submits what lies before the cut and withholds what lies at or after it. Withholding is the only thing that protects a turn from being summarized. If the conversation uses tools, the application also has to place the cut so that a tool call and its result are never on opposite sides.

**What this means for existing code.** A program may already have a compaction loop, one that submits the whole history when it grows too large and then replaces the history with the returned message. Two steps in that loop change:

1. The compaction request receives the older messages instead of the entire history.
2. The new history is the returned message followed by the kept turns, where it used to be the returned message alone.

The loop's `stop_reason` check stays as written, and so do all requests made after the swap. The rules for continuing from the summary apply unchanged.